A retried webhook delivery may reach a different Cloudflare isolate, one whose memory has no record of the first attempt. In the Cloudflare Worker sandbox demo of anthropics/claude-quickstarts, correctness does not rest on catching such repeats: the server claims work items atomically, and the runner for a session is fetched if it exists or created if not. The demo still applies a best-effort check on the event ID in isolate memory, keeping "in flight" apart from "handled".